A pizza-ordering bot forces a tool call on every turn and halts output at a custom marker. When its developer added a step that summarizes long group orders, copying the normal request and adding one parameter, the Claude API refused it.

The step uses on-demand compaction (beta, header `compact-2026-09-04`), where `"compaction": {"type": "summarize"}` makes Claude return a summary block instead of a reply. Four settings must be absent from such a request:

* `context_management`, which can't be combined with on-demand compaction on one request
* `stop_sequences`
* `output_config.format`
* `tool_choice` of type `any` or `tool`

The last three are output controls. They would do nothing on a summarization call, and the API rejects them. The bot should drop its stop sequence and forced `tool_choice` for this one request while keeping the system prompt and tool definitions unchanged.